**My understanding is that Claude Code only counts prompt cache misses and leaves me to guess why they happened. Is that right?**

Not from v2.1.260 on. In Claude Code v2.1.260 or later, the `Prompt cache (main)` line in the output of `/usage` also names the likely cause of the most recent miss. The text looks like this:

```
likely cause: tool definitions changed
```

Two limits apply. The cause appears only when Claude Code can identify one, so some misses come without an explanation, and it describes the last miss rather than every miss in the session. The `Prompt cache (main)` line itself, with hit ratio, miss count and warm status, needs only v2.1.251, so versions between the two show the line without the likely-cause text.